Priya, a backend developer, asked Claude Code to hand a dependency audit to a helper and wait for the result. A rate limit hit halfway through. One day she got half an audit back, and another day she got only an error.

Both results are normal for a foreground subagent, a helper with its own context window that blocks the main conversation until it completes. If a rate limit, overload, or server error cuts it off after it has produced text output, the Agent tool returns that partial output with a note that the subagent was cut off and didn't finish its task. If it produced nothing, or only tool calls, it fails with this message, followed by the error detail:

```text
Agent terminated early due to an API error
```

Priya should treat the partial audit as incomplete. After the error clears, she can ask Claude to retry or resume the subagent.